**Is there a setting to turn off the comment check that blocks attestation saves in claude.ai?**

*It looks like overzealous validation, and I'd rather bypass it than file a ticket.*

Treat it as a safeguard. When the Security posture page in claude.ai refuses to save an attestation and the message is about the attestation's comment, the refusal is deliberate. A comment may exist that is hidden from you, and saving might delete it.

Read the message before you act, though. The page can also refuse a save for unrelated causes, and those refusals come with other messages. The comment-protection explanation fits the two messages that say the page no longer shows a comment for your organization or that a comment couldn't be loaded.